`ANTHROPIC_FEDERATION_RULE_ID` and three companion variables, `ANTHROPIC_ORGANIZATION_ID`, `ANTHROPIC_SERVICE_ACCOUNT_ID`, and `ANTHROPIC_WORKSPACE_ID`, point the Anthropic SDK at a Workload Identity Federation rule when an Idira Secure Workload Access (SWA) workload uses a token provider. A token provider is a function that fetches the JWT-SVID (SWA's short-lived identity token) from the SWA Agent. This list of four takes the place of the five-variable list in the spiffe-helper setup, whose extra entry is `ANTHROPIC_IDENTITY_TOKEN_FILE`.